Someone at an esports league pasted a tournament-system token into a public chat, and the developer ran the emergency script that swaps in a new one. The script had created this login itself, yet the swap failed with `400` and `credential_read_only`.

The script uses the Claude Tag API, in beta for Claude Enterprise organizations only, to update a credential in a Bundle. Adding a credential through the API doesn't keep it editable there: a later change in claude.ai can make it read-only, and from then on the API can't rotate its secret. A person has to change the credential in claude.ai.

The league now runs a daily `GET /credentials/{credential_id}` on each login that the script rotates and raises an alert when `read_only` turns `true`, so the emergency plan lists the right route for each secret.